**Event Viewer and firewall checks for a blank Claude Desktop launch**

Event Viewer on Windows is where to look for crash logs when Claude Desktop opens to a blank or unresponsive screen. The logs are under **Windows Logs → Application**. A separate check applies on a managed network: confirm that the firewall allows the CDN hosts named in the network access requirements for Claude Desktop. Both checks come after restarting the app and checking for updates.